# How to run a desktop task with the tool runner (Anthropic TypeScript SDK)

This procedure lets a model operate a desktop through `computer_toolset_20260801`, a single `tools[]` entry that provides a family of desktop tools (`screenshot`, `left_click`, `type` and more), known as members in the SDK's identifiers.

**1. Write the driver.** No desktop driver ships with the SDK, so subclass `BetaAbstractComputerToolset20260801` and implement the tools that your backend supports. The class is called `MyDesktop` here.

**2. Give it a correct `close()`.** Call the parent method before anything else, because it waits for calls that are still in flight. Shut the backend down afterwards.

```ts
override async close() {
  await super.close();
  await this.backend.close();
}
```

**3. Pass the instance to the beta tool runner.** The driver object goes straight into `tools`. The `confirm` option is your own approval function, which is asked before each call runs.

```ts
import Anthropic from '@anthropic-ai/sdk';
import { MyDesktop, confirm } from './my-desktop';

const desktop = new MyDesktop(backend, { confirm });
try {
  const runner = new Anthropic().beta.messages.toolRunner({
    model: 'claude-sonnet-5-6',
    max_tokens: 1024,
    tools: [desktop],
    messages: [{ role: 'user', content: 'Open the calculator and compute 17 * 23.' }],
  });
  for await (const message of runner) console.log(message);
} finally {
  await desktop.close();
}
```

**4. Keep the `finally` block.** Closing the desktop is your job, and the runner never does it.

**5. Expect ordered execution.** When one turn contains several computer actions, the runner performs them in order and stops at the first that fails or is refused. If a turn holds a click followed by typing and the click fails, nothing is typed. Tools in that turn that don't belong to the computer toolset still run.